Get Connector Request Block is the endpoint in Anthropic's beta organization API that retrieves the organization's Connector Request Block for one directory connector. A Connector Request Block is the record that blocks a directory connector for the organization. The connector in question is named in the path by its `directory_connector_id`, and the method is GET:

```
GET /v1/organizations/connector_request_blocks/{directory_connector_id}
```